Cowork surprised Thomson Reuters CTO Joel Hron with how strong it is on everyday enterprise files, especially spreadsheets and presentations. He told Anthropic that its ability to analyze, transform and generate outputs in those formats was "extremely impressive, even early on." Hron also recounted that some employees who were skeptical at first came back a couple of hours later and said, "I'm converted."